**When installs from your new Claude Code marketplace fail**

If people can't install a plugin from a Claude Code marketplace you just built, two mistakes are the most likely. One is a relative path that starts from the wrong directory, which you fix in the plugin entry's `source` field. The other is a mismatch between two identifiers: the entry `name` in `marketplace.json`, which lists the plugin, and the `name` that the plugin declares in its `plugin.json`.